Olumide manages a team where both people and automation set up bot identities. He has been asking in chat who made which one, and the answers are unreliable.

The Claude API records this on the `ServiceAccount` object, which describes a service account (a named non-human identity in the organization) and is returned by `POST /v1/organizations/service_accounts`. Three fields name an actor: `created_by_actor_id` for whoever created the account, `updated_by_actor_id` for whoever last updated it, and `archived_by_actor_id` for whoever archived it.

Each holds a tagged ID that starts with either `user_` or `svac_`, and `svac_` is the prefix that service account IDs carry. Olumide can read the prefix to see which kind of actor was involved. His code must handle missing values as well, because each of the three fields is a string or null. Only the last updater is given, not earlier ones.